Working mostly in a terminal, Bogdan wants to test how his MCP server's JSON description is hosted without opening a graphical tool each time. He also wants to see what traffic such a test sends.

The description is a Server Card, a static document for a remote MCP server. In the MCP Inspector web client (since 2.21.0), the **Server Card Hosting Checks** report has a **Checks** section whose header gives the totals, and **Requests** lists every request that the run made.

For the terminal, the Inspector CLI offers `server-card/check`, which runs the same checks minus the **CORS (this browser)** group. That group is a real `fetch` from the Inspector page and is the ground truth for cross-origin access, since only a browser enforces CORS, so Bogdan needs the web client for that result.